**Precision, recall, specificity: when they apply**

Precision, recall and specificity are the confusion-matrix metrics, so called because they come from sorting results into true and false positives and negatives. They are the ones to propose when the input set of an eval for a Claude-powered app holds both positive cases, where the condition being tested is present, and negative cases, where it is absent. For a mixed set of that kind, accuracy by itself is not the recommended measure.